**How do I work out which Slack channel a Claude Tag event in the Activity Feed is about?**

Go through the binding event. The feed identifies a Slack channel or workspace by an agent ID that starts with `cagt_`, and no response from the Claude Tag API (beta, Claude Enterprise only) contains that ID.

Find the `ccr_agent_slack_binding_created` event whose `agent_id` equals your `cagt_` value. It holds Slack's own IDs in `slack_team_id` and `slack_channel_id`. For a workspace, `slack_channel_id` is empty.

The lookup works only if the feed recorded that binding event. A channel set up before the Compliance API was first turned on, or while it was off, won't have one, so handle the unmatched case.